**I resumed a Claude Code conversation and got "Previous session is unavailable — run /remote-control to start a new one". What happened?**

Claude Code tried to bring back the Remote Control session you had earlier and couldn't. Remote Control is the Claude Code feature that lets claude.ai/code or the Claude mobile app connect to a session running on your machine. When this message appears, Claude Code has stopped rather than starting a new remote session on its own.

You can see `Previous session is unavailable — run /remote-control to start a new one` in two situations. One is after you resume a conversation with `claude --resume` or `claude --continue`. The other is after a disconnect, when Claude Code reconnects on its own.